**Q: A client sent my MCP server the same answer twice through `tasks/update`, and once with a key I never issued. Should I return an error?**

No, ignore those responses. In the MCP Tasks extension, `tasks/update` is how a client answers a task that is in the `input_required` status. Your server's handler has three duties:

1. Accept `inputResponses` that are keyed to outstanding `inputRequests`, the requests your server surfaced and is still waiting on.
2. Acknowledge the call with an empty result.
3. Ignore responses for unknown keys or for keys that are already satisfied.

The duplicate answer is an already-satisfied key, and the key you never issued is an unknown one, so the third rule covers both. The acknowledgment is empty, so a polling client sees the new status through `tasks/get`.